**Reverse lookup cards: given the action, name the routes**

Reading an inherited AWS IAM policy for Claude Platform on AWS means working backward from an action in the `aws-external-anthropic` namespace to the API routes it opens. Each card also gives the CloudTrail class, Data (data-plane operations) or Management (control-plane operations).

**`GetBatchInference`.** Two routes: `GET /v1/messages/batches/{id}` and `GET /v1/messages/batches/{id}/results`. A policy with a `Get*` wildcard includes it, so that principal can download batch results. Submitting a batch is separate: `CreateBatchInference` for `POST /v1/messages/batches`. Data.

**`RevealAccountComplianceReviewCases`.** Two routes: `GET /v1/compliance/review/cases` and `GET /v1/compliance/review/cases/{id}`. Management.

**`RevealAccountComplianceReviewNotices`.** `GET /v1/compliance/review/notices`. Management.

**`RevealAccountComplianceReviewItem`.** `GET /v1/compliance/review/items/{id}`. Management.

**`RespondToAccountComplianceReviewCase`.** `POST /v1/compliance/review/cases/{id}/respond`. It is a different action from the one that reads a case. Management.

**`ListComplianceActivities`.** `GET /v1/compliance/activities`. Management.

**`CreateUserProfileEnrollmentUrl`.** `POST /v1/user_profiles/{id}/enrollment_url`. Data.

**`CreateUserProfile` and `UpdateUserProfile`.** Both are `POST` routes, the first on `/v1/user_profiles` and the second on `/v1/user_profiles/{id}`. Data.

**`CreateWorkspace` and `ListWorkspaces`.** One path, `/v1/organizations/workspaces`, with `POST` for the first and `GET` for the second. Management.

**`UpdateWorkspace`.** `POST /v1/organizations/workspaces/{id}`. Management.